An admin of a Claude Enterprise organization who wants to set how much a member may spend, or to decide on a request for a higher limit, can do both through an API. These capabilities moved out of public beta and are now generally available. They are the spend limits features of the Claude Enterprise Admin API.